**Briefing for portal developers: events from the merchant agent**

`MerchantAgent.stream_turn`, in the `merchant_agent_runtime` package of Anthropic's `commerce-agents` repository, yields events for a merchant portal to render. The event types are listed in `commerce_common/streaming.py`.

| Event | What it carries |
|---|---|
| `ui` | A validated, enriched payload |
| `ui_partial` | A component while its call streams |
| `change_update` | A change's whole record each time it moves; a successful `stage_*` call also sends the preview card |
| `progress` | The analysis delegate's status lines while `run_analysis` runs |
| `tool_call` | The call's `status` line, as the event's `label` |
| `error` | A plain notice |

**Frequency of partial frames.** Turning on `eager_partial_frames` changes `ui_partial` frames from structural changes to every visible change. Tools themselves start early: with `eager_tool_dispatch`, a call executes as soon as its content block closes, and the model goes on writing the rest of the round.

**Source of `progress` events.** They come from the `run_analysis` delegate, which `analysis.py` builds when `enable_analysis` is set. A run stops at `analysis_timeout_s`, and the executor permits `max_delegate_calls_per_turn` runs in one turn.

**Two routes to an `error` event.** The runtime ends a turn with an `error` event in three cases: the model declined the turn, the turn went past the context window, or the turn showed nothing. An API or stream error is handled differently. It propagates out of `stream_turn`, and the host application catches it and emits the `error` event itself. The file `examples/demo_common/host.py` shows a host doing this.